Echoing received advisor content back into a Claude Managed Agents (beta) session will fail with a 400 validation error if it includes the placeholder `{"type": "redacted"}`, because clients may not send such blocks. On the receiving side, plan for both that placeholder and ordinary `text`, since an advisor model may switch policy without any API change. The advisor's thinking is withheld in every case. These rules cover the `advisor` setting, which is unavailable on Amazon Bedrock.